**Q: If a cloud lists extended thinking as supported, every budget-capable Claude model works there, yes?**

No, the model list varies by platform. Extended thinking (the fixed `budget_tokens` mode on the Messages API) works with five IDs: `claude-mythos-preview`, `claude-haiku-4-5-20251001`, `claude-opus-4-5-20251101`, `claude-opus-4-6` and `claude-sonnet-4-6`. The two 4.6 models are marked deprecated.

- **Claude API:** all five models.
- **Amazon Bedrock and Microsoft Foundry (hosted on Azure):** Claude Haiku 4.5 only.
- **Amazon Bedrock (bedrock-runtime), Claude Platform on AWS, Claude Models on Google Cloud (Anthropic managed and Google managed), Microsoft Foundry (hosted on Anthropic):** Claude Opus 4.5 and Claude Haiku 4.5, plus Claude Opus 4.6 and Claude Sonnet 4.6 as deprecated.

Claude 4.7 and later models reject extended thinking with a 400 error.